An educator who prefers an AI assistant other than Claude, or who likes to combine several models and products, can still complete every exercise, because no particular language model or vendor is required. Claude appears in many examples only as a convenient reference. This freedom of choice applies throughout the Claude Academy course on teaching AI Fluency, which prepares educators to teach the AI Fluency Framework.